A quoting tool at a chatbot agency multiplies each model's input price by one fixed fraction to estimate what reused prompt text will cost. Its estimates for some clients look too high.

The fixed fraction is the bug. In prompt caching on Claude Platform, a cache read (reusing content that is already cached) is priced as a share of the base input price, and the share differs by model:

- 2.5% on Claude Fable 5.2, Claude Mythos 5.2, Claude Fable 5.1, and Claude Mythos 5.1
- 5% on Claude Opus 5.6, Claude Opus 5.5, Claude Sonnet 5.6, and Claude Sonnet 5.5
- 10% on other models

The tool needs a rate per model. Per million tokens, Claude Sonnet 5.6 at $2 input reads for $0.10, Claude Opus 5.6 at $4 reads for $0.20, and Claude Fable 5.2 at $8 also reads for $0.20.